Running Claude Cowork tasks on a user's own computer relies on a workspace that the Claude Desktop app downloads. While that download is under way, the user sees the text "Setting up Claude's workspace..." on screen. This holds for the legacy Cowork experience, in which the message box offers **Chat** and **Cowork** as two choices and Cowork is the one where Claude carries out the steps toward a stated outcome.